Kofi maintains a Claude Code mod, plugin code that hooks session events, which records a note each time a conversation is compacted. After an update the notes stopped, although `/compact` itself still ran.

His mod watches `session.append` and matches `/compact`'s output on door `command`. Claude Code 2.1.333 (November 30, 2026) changed that route: what `/compact` prints now reaches `session.append` by door `compaction`. The change breaks any mod that matches `/compact`'s output on door `command`, because the output no longer arrives there. To repair the mod for 2.1.333 and later, Kofi changes the door his `session.append` hook matches from `command` to `compaction`, then runs `/compact` to confirm that the note is written.